**Our admin asked whether we want Microsoft Foundry hosted on Anthropic or on Azure. We compact long chats and keep Claude's reasoning. Does the choice matter for that?**

Yes, hosting decides which models you can use. The feature is compaction and preserved thinking, in which thinking blocks in turns kept after an API-written summary can stay valid. It's in beta on the Messages API under both options and requires the `compact-2026-09-04` header.

Both hosting options support Claude Opus 5.5, Claude Sonnet 5.6, Claude Sonnet 5.5 and Claude Haiku 5.5. Microsoft Foundry (hosted on Anthropic) has five more that the Azure-hosted list omits: Claude Fable 5.2, Claude Fable 5.1, Claude Mythos 5.2, Claude Mythos 5.1 and Claude Opus 5.6. That makes nine models against four.